**Q: What changed in Duvo's agent architecture after adopting the Claude Agent SDK?**

A: Handovers stopped costing context. The Claude Agent SDK is a collection of tools for building agents on top of Claude Code, and Duvo uses it to orchestrate procurement and supply chain workflows. Ondrej Romancov, Duvo's Head of Product Engineering, said in Anthropic's case study: "Before the SDK, critical context disappeared between agent handovers." He described the current design this way: "Now we run one capable agent per job with access to all the tools it needs. Context stays intact across the entire operation."